**The tool printed output, but my `&&` chain stopped**

*I run a `tools/call` with the MCP Inspector CLI, a response shows up, and the next command never runs. Exit code is 5. The call went through, didn't it?*

The call reached the server, and the server said no. A `tools/call` that returns `isError: true` still prints its payload, but the CLI exits `5` so that an `&&` chain doesn't proceed on a failed call.

Exit `5` has three causes, named by `code` in the JSON error line on stderr:

- `tool_is_error`: the tool returned `isError: true`
- `tool_not_found`: the tool wasn't found
- `server_error`: the server answered with a JSON-RPC error, such as an unknown prompt or a method the server lacks

A printed payload together with exit `5` fits the first.